**Sorting failed MCP auto-connect exchanges by cause**

Code that groups failed MCP token exchanges from the Claude Compliance API (`GET /v1/compliance/activities`) needs a category for each failure. Two categories name the authorization server ("authorization_server_rejected", "authorization_server_unavailable"), one names the identity provider ("identity_provider_rejected"), two name SSO ("sso_session_invalid", "sso_connection_unsupported"), and two are refusals made before any exchange was attempted ("connector_scope_not_granted", "identity_assertion_refused"). On a `mcp_server_managed_auth_token_exchanged` activity, which covers enterprise managed authorization (auto-connect), these strings arrive in `error_type` when `outcome` is "failure". Since more values may appear later, such code should map any unknown string to a generic failure.